**Q: We're a healthcare company and want to try Claude Tag. First steps?**

Anthropic's September 14, 2026 article advises reviewing the Claude Tag best practices for healthcare organizations first, then starting with one channel. Turn Claude Tag on for an alert or support-engineering channel, connect GitHub, and let the team work with it for two weeks before widening the allowlist of approved channels. Claude Tag is the beta product that brings Claude into Slack as a teammate. As of that date it was not yet covered by Anthropic's Business Associate Agreement, and the healthcare organizations described were using it in channels and with connectors that never touch protected health information (PHI).